**An assistant that joins conversations uninvited**

Grace coordinates volunteers for a food bank through a busy Slack channel. Claude sometimes replies to posts that were meant for other volunteers. She has been answering "not now" in individual threads, and it happens again the following day.

Claude Tag picks up untagged posts when it judges that a reply is warranted. Grace can change that for the channel with one message:

```text
@Claude stay quiet in this channel unless tagged.
```

This wording describes standing behavior for the channel, so Claude applies it beyond the conversation in which she sends it. It is channel-wide, affecting every thread and not only Grace's. Volunteers who want help with a schedule or a summary can still get it by tagging `@Claude` in their message.